When the network hiccups at a regional airline, its crew-scheduling team wants their Compliance API importer to recover without a human, but resending everything has only repeated the same failures. Claude Platform's Compliance API gives each status its own retry rule, so the importer can branch on the code:

- **400, 401, 403, 409:** do not retry until the cause is fixed, for example a rejected parameter, an expired key, a missing scope or a conflicting resource state.
- **404:** usually do not retry.
- **429:** wait the seconds in the `retry-after` header, then retry.
- **500:** read the `x-should-retry` header first, because it decides.
- **502, 503, 504, 529:** generally retry with exponential backoff, unless `x-should-retry` is `false`.

With that split, a bad key goes to an engineer right away, while a brief 503 is absorbed automatically.